Limiting a Claude for Office add-in rule to particular documents requires a way to say which documents are meant. At present a rule can point at the open document (`open_file`) or an uploaded one (`uploaded_file`). Both can be matched by Microsoft Purview sensitivity label, while matching by file path is for the open document. Additional kinds of target fit the same structure, with no new config key required. In `access_policies` this part of a statement is the `resource`, and its `type` field serves as the extension point.